**Q: What can I switch on in the Zoom Video SDK UI Toolkit? I only know about video and audio.**

The `ui-toolkit/web` reference skill, part of the partner-built Zoom plugin in the anthropics/knowledge-work-plugins repository, lists nine features for this prebuilt video UI library:

- `video`: enables the video layout and sending/receiving video
- `audio`: shows the audio button, sends and receives audio
- `share`: screen sharing
- `chat`: in-session messaging
- `users`: the participant list
- `settings`: device selection and virtual background
- `preview`: a camera and mic preview before joining
- `recording`: cloud recording, which needs a paid plan
- `leave`: the button to leave or end the session

The skill's examples pass chosen names as strings in the `features` array of the config given to `uitoolkit.joinSession`, for example `features: ['video', 'audio', 'chat']`.